**Q: No agent here, just one Claude tool call that fills in a shipment record with an address object inside it. Strict mode is an agents-only thing, right?**

It isn't limited to agents. Agentic workflows are one reason to choose strict tool use on the Claude API, and there are three others: you need tool parameters validated, you need type-safe function calls, or you have a complex tool with nested properties. A shipment record that contains an address object fits the third case directly. Add `"strict": true` at the top level of the tool definition, and on a supported model such as `claude-sonnet-5-6` the `input` follows your `input_schema` whenever the stop reason is `tool_use`. Check the nested schema against the JSON Schema limitations first, because strict mode supports only a subset of the standard.